# Troubleshooting built-in tool input in the TypeScript Agent SDK

These entries cover built-in Claude Code tools whose input fields seem to have no effect.

**An exported variable is gone in the next `Bash` call.**
Shell state, including exported environment variables, is not kept from one command to the next. The working directory is kept, even for commands in later turns of a multi-turn session, although there are limits on which directory changes carry over. Put the export and the command that needs it into one `command` string.

**A foreground command got less time than its `timeout` asked for.**
A foreground `timeout` is limited to 600000 ms by default, and anything higher is clamped. On Claude Code v2.1.285 or later, setting `run_in_background` turns `timeout` into the background time limit. That limit is 1800000 ms if the field is absent, and it cannot exceed 7200000 ms unless the cap is raised.

**A subagent ignored the `mode` in its `Agent` call.**
The `Agent` tool launches a subagent, and its `mode` field is deprecated. Claude Code v2.1.212 and later disregard it. The subagent inheritance rules determine whether the subagent uses the parent session's permission mode or the `permissionMode` in its definition, so inspect those two settings.

**A skipped question looks like an ordinary answer in `tool_use_result`.**
For the `AskUserQuestion` tool, which asks the user clarifying questions, a skip is described as text in `answers`. To make it distinguishable, also set `unanswered` on that question's entry in `updatedInput.annotations`, for example `{ unanswered: "skipped" }`. Do this only when `ask_user_question_unanswered_v1` appears in `SDKSystemMessage.capabilities`.